**How much does a whole agent run consume when Claude calls tools from code?**

*Hi! We're thinking about an agent that digs through expense data, and my manager wants a rough sense of tokens and time from start to finish. Is there a worked example?*

Yes. The Claude Cookbook's tutorial on Programmatic Tool Calling (PTC), the Claude API feature in which Claude writes code that calls tools within the code execution environment, measured a full run. Published November 24, 2025 and using `claude-sonnet-4-6`, its agent analyzed an engineering team's Q3 travel expenses through a mock API and identified who exceeded their budget. The complete PTC run used 15,919 total tokens and took 34.88 seconds. Those figures describe that one example task and its mock data, and the token count spans every call in the run.